**Rolling an agent edit out to its deployment in a single apply**

Every change to a Terraform-managed agent publishes a new version. Whether a deployment adopts that version depends on how it refers to the agent. With the Anthropic Terraform provider, pass both the agent's ID and its `version` attribute to the `agent` argument of `anthropic_beta_deployment`:

```hcl
agent = { agent = { id = anthropic_beta_agent.reporter.id, version = anthropic_beta_agent.reporter.version } }
```

An apply that modifies the reporter now carries the deployment along. The version is optional, but a deployment that names only the ID stays on the version it already has.